Parallel patterns, in which agents run simultaneously and independently, should not be used in three coordination-related situations, according to Anthropic's "Building Effective AI Agents" guide. The first is when the agents can't reliably coordinate changes to shared state or external systems while running at the same time. The second is when no clear conflict resolution strategy exists for contradictory results from the agents. The third is when the logic for aggregating results is too complex or lowers the quality of the results.